**Questions and answers on TRES Finance ledger link parameters**

*What produces these links?*
The tres-ledger-link skill in the TRES Finance plugin for Claude Code, found in the anthropics/claude-plugins-community repository on GitHub. It answers requests for a "ledger link", "dashboard link" or "filter URL" with a shareable, reusable URL that opens the ledger's Transactions tab under exact filters for dates, wallets, assets, tags, status, amount and more.

*Which values are lowercase?*
Platform names in `platforms` (`ethereum`, `bitcoin`, never the uppercase enum) and bookmark types in `filterByBookmark`.

*Which keep uppercase forms?*
`activities` expects tag IDs like `SPAM` or `STAKING`, and also accepts `no-label`. `assetClasses` expects enum IDs like `CRYPTO`, `FIAT` or `NFT`. `actions` expects financial action enum names like `SEND` or `RECEIVE`.

*How can a link target a contract call or a single transaction?*
`functions` filters on decoded function names, `methodIds` on 4-byte hex method IDs such as `0xa9059cbb`, and `transactionHash` on transaction hashes. These are comma-joined multi-select filters, as are `assets`, `automations`, `applications` and `protocols`, which take IDs.

*How is a boolean filter switched off?*
By leaving it out. False is the default for `showSpam`, `missingFiat`, `failedTransactions`, `nonTaxableType`, `missingCostBasis`, `internalTransactions` and `ignoreFee`, so the skill never emits `=false` for them. They appear only when on, as in `?showSpam=true&missingFiat=true`.

*When do pagination parameters appear?*
Both `page` and `pageSize` are integers. The first is dropped when it equals `1`, and the second is dropped at its default of `20`.